Which measurements end up in front of the person choosing a faster setup for a Claude API workload? They are not the ones gathered while candidates were being selected. Both picks, the best at or under today's cost and the best inside the cost limit, are run again, and those new numbers are reported for the user to decide on. The measured latency search calls this closing step the re-run in a fresh pass.